Hana administers Claude Enterprise for a logistics firm. A build engineer has asked her for a credential so that the nightly pipeline can push updated plugin files, and she isn't sure what kind of key to hand over.

The pipeline will call Create Plugin Version in the Plugins API, `POST /v1/organizations/plugins/{plugin_id}/versions`. The credential this endpoint accepts is an Admin API key carrying the `write:plugins` scope, so that is what Hana should provide. The engineer sends it in the `Authorization` header:

```bash
curl https://api.anthropic.com/v1/organizations/plugins/$PLUGIN_ID/versions \
    -H 'Content-Type: multipart/form-data' \
    -H 'anthropic-version: 2026-10-21' \
    -H "Authorization: Bearer $ANTHROPIC_API_KEY" \
    -F 'files[]=@/path/to/file'
```

Here `$ANTHROPIC_API_KEY` holds the Admin API key with `write:plugins`.